**Our config holds a mix of older and newer Claude API model IDs. Do any need rewriting for the Anthropic-operated offering on Google Cloud?**

None of them need reformatting. Claude Models on Google Cloud (Anthropic managed) identifies models by their Claude API IDs, with no change in spelling. That holds for Claude 4.6 and later models, and it holds equally for models earlier than Claude 4.6. A dated ID such as `claude-haiku-4-5-20251001` is sent exactly like that, with the hyphen before the snapshot date intact.

The `@` form you may have come across, `claude-haiku-4-5@20251001`, is specific to Claude Models on Google Cloud (Google managed), and there it applies only to models earlier than Claude 4.6.